Planning the next sprint for a library catalogue app, Olumide has room for only a few security fixes. One item is a SQL injection that only signed-in users can reach and that reveals a handful of non-sensitive fields. He wants to understand its rating before ranking it against the others.

Claude Security, in beta for users on Claude Enterprise plans, labelled it Medium, third on a scale that runs Critical, High, Medium, Low. A Medium finding has limited impact, for example a small amount of non-sensitive data, and it comes with one realistic precondition such as a login. Olumide's item fits the typical example: SQL injection behind a login that exposes only a few non-sensitive fields. The rating reflects how exploitable the issue is in his codebase, not the SQL injection category itself.